**MessageDisplay hook input in Claude Code**

MessageDisplay is the Claude Code hook event that runs while an assistant message streams to the screen. Besides the common input fields that hooks share, its JSON input carries five fields of its own: `turn_id` (the UUID of the current turn), `message_id`, `index`, `final`, and `delta` (the new text). A first batch looks like this:

```json
{
  "session_id": "abc123",
  "transcript_path": "/Users/.../.claude/projects/.../transcript.jsonl",
  "cwd": "/Users/my-project",
  "hook_event_name": "MessageDisplay",
  "turn_id": "0c9e6a2f-7d41-4f4e-9a15-3f4f7c2b8d10",
  "message_id": "5b2a9c8e-1f63-4d8a-b7c4-9e0d2a6f1c3b",
  "index": 0,
  "final": false,
  "delta": "Here is the plan:\n"
}
```